**Four more reasons to object to a subpoena**

The material may need a protective order, the requester may already hold it from another party, the company may not possess it, or service may have been improper. Two of these grounds carry a condition: a claim of not possessing documents is to be recorded with specificity, and service is to be measured against the researched rule's requirements. Anthropic's `subpoena-triage` skill, in the claude-for-legal repository's litigation-legal plugin, groups the four as other objection grounds, separate from its scope, burden and privilege analysis.